At a trivia night, the host's tablet asks an agent for tiebreaker questions while the room sits waiting. To shorten the pause, the developer has been cutting the system prompt down line by line and adding "be quick" to it.

Claude Managed Agents has a setting to try here: fast mode, turned on with `speed`. The agent's `model` field has to change from a bare model ID string to the object form that also carries `effort`:

```json
{"id": "claude-opus-5-5", "speed": "fast"}
```

That value enables fast mode on Claude Opus 5.5. `speed` applies only to a model that has fast mode, so it shouldn't be copied onto another model ID without checking. A per-session `model` override replaces the agent's `model` object in full, so an override meant to stay in fast mode needs `"speed": "fast"` in it again.